**I want my agent to be able to edit files freely, but I'd like to look over what it did before anything touches the real copies. I assumed my only choices were read-only or full write access. Is there something in between?**

There is: an overlay filesystem. With one in place, a Claude Code or Agent SDK agent can write as it works, yet the underlying files are left unmodified. Its changes are stored in a separate layer, and you then inspect that layer and either apply the changes or discard them.

That makes an overlay the fit when you want review before persistence. By comparison, `tmpfs` mounts clear everything when the container stops, and a dedicated volume keeps output fully persistent.